So that product counsel is not caught off guard, the Product Legal plugin on the Claude marketplace checks the launch tracker (Jira or Linear) every day. Upcoming launches that probably need legal review get flagged in advance. A user can also set off the check by asking "what launches are coming". The component responsible for this monitoring is `launch-watcher`.